An operations engineer's new Claude Code plugin includes automation that should run on events and a connection to an external database, but he can't tell whether either is active. The `/plugin-dev:create-plugin` workflow in Anthropic's plugin-dev plugin recommends one tool for each case during Phase 7 testing.

Hooks are the event-driven part of a plugin. To see hook execution, the workflow recommends:

```bash
claude --debug
```

MCP (Model Context Protocol) servers handle integration with external services such as databases and APIs. To verify the servers and their tools, the workflow recommends this command:

```
/mcp
```

These two tools match two items on the Phase 7 verification checklist: that hooks activate on events and that MCP servers connect. Both items apply only when the plugin includes those components.